**Lattice on the Claude marketplace**

Lattice is a plugin listed on the Claude marketplace under the tagline "Lattice, wherever you work." The listing describes a component called Lattice MCP, which connects performance-management context into Claude. That context includes meetings, feedback, goals and updates.

Lattice's case for the plugin begins with an observation about where this kind of work takes place. In the listing's words, "Performance management doesn't happen just in performance management software." Lattice names the other places it happens: meetings, feedback, goals, updates, "and increasingly in the AI tool you open before your email." The plugin follows from that premise. If people are already working in an AI tool, Lattice MCP brings the relevant context to that tool.

The listing names two groups of users and what each can do. Employees can submit updates. Managers can draft stronger reviews and prepare for people conversations. Lattice says these tasks can be done without leaving the conversation with Claude.

Access is the last point the description covers. According to Lattice, the connection brings Lattice data into the flow of work, and it is "grounded in the same permissions customers already trust."

The four parts of the description therefore answer four questions: what the product is (a Claude plugin built on Lattice MCP), why Lattice offers it (performance management is spread across many places, AI tools increasingly among them), who uses it (employees and managers), and on what terms the data arrives (the permissions customers already rely on).